**Q: Can I quote a Claude thinking block in a bug report as Claude's word-for-word reasoning? If not, how would I get the real thing?**

Label it as a summary instead. The text in a thinking block from the Claude API is not a verbatim record of what Claude thought. A separate model reads Claude's full thinking and writes a summary that retains the key ideas, and that summary is what you receive. Changing the thinking `display` value won't get you the original, since none of the values returns raw thinking. Needing the raw thinking is rare, and the route for that case is to contact Anthropic sales at sales@anthropic.com.